**Gift history analysis with the Blackbaud connector: time periods**

Gift history analysis is a use of the Blackbaud connector in which Claude reviews a donor's donations in Raiser's Edge NXT. Requests for it should specify a time period, as in "What are the details of John Doe's donations over the past year? Include amounts, dates, and campaigns." The analysis works well with 1–3 year timeframes.